Reaching the Anthropic API requires internet access, so the ECS tasks of the Claude Code Agent are allowed it. The persistent storage is kept more closed: EFS mount targets live in private subnets, and a security group admits only ECS tasks to the file system. For simplicity, everything is deployed into the existing default VPC. These four choices make up the network design of the CDK stack in Anthropic's riv2025-long-horizon-coding-agent-demo repository, which is archived and provided as-is for reference.